Storage, memory, and costs for embeddings can be cut by 4x or by 32x if each value is kept at lower precision. The 4x saving comes from replacing 32-bit floating-point numbers with 8-bit integers, and the 32x saving from replacing them with single bits. This conversion is called quantization. On Voyage AI models that support it, a developer requests it by setting `output_dtype` to `int8`, `uint8`, `binary`, or `ubinary`; the fifth value, `float`, keeps 32-bit numbers.